**Our Bedrock integration is built on Converse. Can we switch on Resumable Messages there, or do we have to move clouds?**

You can stay on Amazon Bedrock, but Converse won't do it. With `bedrock-runtime`, the Resumable Messages beta works through InvokeModel only. One more Bedrock limit applies: the feature isn't available in AWS GovCloud, on either Amazon Bedrock or `bedrock-runtime`.

Resumable Messages (beta header `resumption-2026-10-08`) is in beta on every platform that offers it:

- Claude API
- Amazon Bedrock, including `bedrock-runtime` through InvokeModel
- Claude Platform on AWS
- Claude Models on Google Cloud, both Anthropic managed and Google managed
- Microsoft Foundry